"If nothing is stored, why are we providing storage?" asks a developer joining a container-port scheduling project. His company uses Enterprise Frontier Safeguards zero data retention (EFS ZDR), a beta arrangement for the Claude API.

Under EFS ZDR, the words "not stored" in Anthropic's feature eligibility tables mean not stored by Anthropic. Sealed Safety Data goes to the customer's own storage, so the company's storage is an expected part of the arrangement.

Two limits apply when he reads the ratings. For EFS ZDR, the tables cover `api.anthropic.com` only, so he should confirm that this is where the scheduler sends its requests before relying on a row. EFS ZDR also applies only once the setup takes effect, so requests sent earlier can't be assumed to fall under it. Protected health information (PHI) must not be sent to a workspace that uses EFS.